Agent config and Environment template are two inputs of the Claude Managed Agents architecture, and they feed different places. The Agent config goes to Anthropic's orchestration layer, which runs the agent loop: Claude plus its tool calls. The Environment template is used to provision the Container, the tool execution workspace. The two paths meet when the orchestration layer sends tool calls to the Container.